**Sending a first message to Claude from TypeScript or JavaScript**

To say "Hello, Claude" to the model `claude-opus-5-6` and print the answer, a server-side program builds a request with a `messages` array holding one entry whose `role` is `'user'`, a `model` ID, and a `max_tokens` value such as 1024. It awaits the result and logs `message.content`.

```js
import Anthropic from '@anthropic-ai/sdk';

const client = new Anthropic({ apiKey: process.env['ANTHROPIC_API_KEY'] });

const message = await client.messages.create({
  max_tokens: 1024,
  messages: [{ role: 'user', content: 'Hello, Claude' }],
  model: 'claude-opus-5-6',
});
console.log(message.content);
```

In the Anthropic SDK for TypeScript, the method that carries this request is `client.messages.create`.